The outbound document check of the Claude for Manufacturing plugin instructs Claude to read the delimited sendable block on its own before sending a customer quote or supplier RFQ package. The block is rejected if it holds any rate value, whether read from an `MFG_*` environment variable or from the plant profile, confirmed or placeholder, or a figure that is such a value times something. It is also rejected for the word "margin" in any form, or for any description of how a price was arrived at: default rule, customer-specific rule or discount tier.